**What's the difference between exiting 2 in an `Elicitation` hook and in an `ElicitationResult` hook in Claude Code?**

Both events occur during MCP tool execution and both can block, but they act on different things. An `Elicitation` hook handles the request: exit code 2 declines it, and no dialog appears to the user. An `ElicitationResult` hook handles the response: exit code 2 blocks that response, and the action becomes decline.

Choose `Elicitation` when you want the request turned down without any dialog showing. Choose `ElicitationResult` when you want to stop a response from going through. In both cases the outcome is a decline.